**Troubleshooting: which Anthropic Python SDK version introduced this error?**

*Symptom:* a call made with the Anthropic Python SDK fails with an error code or error type that the application has no handling for.

*First check:* the installed version. Version 2.5.0 (2026-11-04) added error classes for HTTP statuses and for API error codes, and put `error_code`, `details` and `api_message` on `APIStatusError`. It also brought error details types and new error type values. An SDK older than 2.5.0 predates those attributes.

*Second check:* where the error came from. These additions arrived in November 2026:

| Error | Applies to | Added in |
|---|---|---|
| `tool_use_limit_reached_error` | session error type | 2.4.0 (2026-11-02) |
| `compaction_limit_reached_error` | session error type | 2.4.0 (2026-11-02) |
| error code for ramp limit errors | API | 2.6.0 (2026-11-05) |
| error codes for External Key validation failures | External Keys | 2.6.0 (2026-11-05) |
| `sandbox_egress_restricted` | Admin API write methods | 2.7.0 (2026-11-09) |
| `sandbox_egress_restricted` | Admin API plugin methods | 2.11.0 (2026-11-19) |
| `image_dimensions_too_large` | API | 2.12.0 (2026-11-20) |
| `api_key_requester_unconfirmed` | Admin API | 2.15.0 (2026-11-30) |
| `user_profile_cleared` | workspace updates | 2.15.0 (2026-11-30) |

Notice that `sandbox_egress_restricted` appears twice: it reached the write methods ten days before it reached the plugin methods. Version 2.6.0, besides its error codes, also added support for signing organization members out everywhere.

*Resolution:* compare the installed version with the row for the error in question, and upgrade to at least that release. Version 2.15.0 or later includes every entry in the table.